**Max image size for Claude on Amazon Bedrock, Messages API? Raw file or encoded?**

The cap is 5 MB per image, and it's measured on the base64-encoded form. Compare the encoded data against the limit, since the size of the file on disk isn't what counts. Base64 is the only image source Bedrock accepts, so every image you send there is subject to this check.

Bedrock also has a lower total request size, which means several images that each pass individually still share a tighter overall allowance. If you shrink files with a lossy format such as JPEG, inspect the result before sending, because heavy compression can make text difficult to read.